**Briefing: the "Discover and plan" stage in Claude Science**

*What the stage is.* Anthropic's Claude Science product guide uses the name "Discover and plan" for early-stage research. It characterizes this work as reading, reconciling and designing, carried out across the literature, public databases and the lab's own prior results. The guide says that Claude Science compresses this cycle, and it lists five use cases.

*Reading the literature.* Claude Science reviews and synthesizes literature across primary sources. Citation verification is done by the background reviewer.

*Assessing targets and indications.* Five inputs are named for this assessment. Four of them are PubMed, ChEMBL, ClinicalTrials.gov and Open Targets, and the fifth is internal program files.

*Designing the work.* The guide groups experiment and protocol design with construct design and with assembly strategy for ordering.

*Scanning trials.* Claude Science covers competitive trial scans, which are cross-referenced with the availability of preclinical models.

*Generating hypotheses.* Hypothesis generation is done against pathway and ontology references.

*What to keep straight.* Several of these use cases come with a named counterpart or check. Literature synthesis is paired with the background reviewer's citation verification, trial scans are paired with preclinical model availability, and hypotheses are paired with pathway and ontology references. Target and indication assessment is the use case for which the guide names specific databases.